Adaptive thinking is the thinking mode of Claude Fable 5.2, and on this model it is always on and can't be turned off. Under adaptive thinking, the model itself decides how much to think, and the effort parameter steers that decision. It differs from extended thinking, the manual mode configured with `budget_tokens`, which belongs to earlier Claude models. Developers control thinking depth on Claude Fable 5.2 through effort.